To list the queues or flows of Zoom Contact Center business hours, an app needs `contact_center:read:business_hours_queue:admin` or `contact_center:read:business_hours_flow:admin` respectively, per the granular OAuth scopes reference in the Zoom plugin for Claude. Listing the business hours themselves takes `contact_center:read:list_business_hours:admin`. Create, get, update and delete operations all use the singular resource `business_hour`:

```
contact_center:write:business_hour:admin
contact_center:read:business_hour:admin
contact_center:update:business_hour:admin
contact_center:delete:business_hour:admin
```